**What key and scope are needed to read project tag values?**

*Setting up a script to read the values of a project tag key in Claude Enterprise. Which credential?*

An organization-level Admin API key that has the `read:project_tags` scope. That is the credential accepted by List Project Tag Values (`GET /v1/organizations/apps/project_tag_keys/{project_tag_key_id}/values`), which returns the values on a tag key's list. Check both things on the key your script uses: that it's an Admin API key at the organization level, and that `read:project_tags` is among its scopes. With curl, the key goes in a bearer header:

```bash
-H "Authorization: Bearer $ANTHROPIC_API_KEY"
```

The project tags Admin API is in beta for eligible Claude Enterprise organizations, so send `anthropic-beta: ce-project-tags-2026-10-09` too.